A backend developer on a recipe-planning app is asked to send traces of the app's Claude calls to the company's new monitoring vendor. He can see the existing setup in the Claude Console, but he holds the developer role and cannot change it.

That is how permissions work for OpenTelemetry destinations. A destination is the configuration that tells the Claude API which observability endpoint receives its spans (records of model requests and tool uses) and how to authenticate there. In a Claude Console organization, the admin role is required both to add a destination and to change one. The developer role can view destinations.

He can review the current configuration himself, then give the new vendor's endpoint and credentials to a colleague with the admin role, who adds or edits the destination on the organization's OpenTelemetry settings page.